**Adding a tool without losing the existing ones**

Suppose a Claude Managed Agents session already has several tools and needs one more. Sending an update whose `tools` array holds only the new entry would leave the session with just that entry. Instead, read the session with `GET`, add the entry to the returned array, and send the complete array with `POST`. The same procedure applies to `mcp_servers`, since both fields use full replacement semantics. Managed Agents is in beta (header `managed-agents-2026-04-01`).